CoinMarketCap MCP covers news and events as well as market numbers. The CoinMarketCap plugin's listing in the Claude marketplace invites users to "Stay informed with the latest crypto news, trending narratives, and upcoming macro events." Three names in the plugin's tool list match those three items: `get_crypto_latest_news`, `trending_crypto_narratives` and `get_upcoming_macro_events`.